**Briefing in questions and answers: Highspot by Seismic for Claude**

*Who is the Highspot by Seismic plugin meant for?*
It is aimed at sellers. Its listing in the Claude marketplace says that it embeds Highspot by Seismic tools, insights and agents directly in sellers' AI workflows.

*What result does the listing say it is after?*
The stated goal is to accelerate sales velocity and increase productivity so that more deals are won. That goal is the listing's own claim, and the tagline echoes it: "Search, share content, and take action to win deals."

*What can someone do with it?*
By the listing's account, a user can look for content, obtain answers, view analytics, and act with personalized guidance from Highspot by Seismic.

*How many tools does the plugin list, and what are they called?*
There are seven. In the order shown, they are search_content, get_content_answer, get_deal_answer, lookup_deal, get_content_recommendations, get_item_content and generate_pitch.

*Which tool names refer to deals?*
Two of the seven have "deal" in their names, get_deal_answer and lookup_deal. The list begins with search_content and ends with generate_pitch.

*Where is the plugin found?*
Highspot by Seismic has its own page in the Claude marketplace at claude.com/marketplace/plugins/highspot, where an "Add to Claude" link opens in a new tab.